**Silent sandbox escape in the TypeScript Agent SDK**

A session can have the sandbox enabled and still let the model run commands outside it, on its own initiative and with no approval prompt. Only the actions that no permission mode auto-approves are left out of this. In effect, the model can escape sandbox isolation silently, and each such command has full system access. Two `query()` settings produce this result when used together. One permits the model to request unsandboxed execution: `allowUnsandboxedCommands`, which is `true` unless changed. The other is `permissionMode` set to `bypassPermissions`.

```typescript
// Risky: allowUnsandboxedCommands is omitted, so it is true
options: {
  permissionMode: "bypassPermissions",
  sandbox: { enabled: true }
}
```